**`owner_user_id` after a member is removed**

The `owner_user_id` filter in the Claude Enterprise Plugins API finds the plugins that belong to a given member, and it keeps working once that member has been removed from the organization. Removal leaves the plugins in the inventory, still listed under the person's `user_id`. That makes it possible to review a departed member's content and remove it. Deleting the member's account is not a dependable cleanup step, because the plugins can stay in the inventory afterward.